A freelance developer is making a study assistant for a language school. The assistant forgets each student between lessons, loses its way on long assignments, and uses its tools without any connection to what it learned earlier. She wants instruction that speaks to all three problems.

The on-demand workshop "Building with Advanced Agent Capabilities for Claude on Vertex AI", one of Anthropic's webinars on claude.com, lists three things that viewers will learn, and they line up with her list. For the forgetting, it teaches how to maintain context across sessions and learn from past interactions. For the long assignments, it teaches how to help agents break down complex tasks, plan sequences of actions and self-correct. For the disconnected pieces, it teaches how to combine memory, reasoning and custom tools into agent architectures. The workshop addresses these skills for Claude on Vertex AI, including how to implement them in production.